A reconciliation pass periodically re-queries an older time window on the Activity Feed of Anthropic's Compliance API. It exists because gap-free windows do not capture everything: an activity indexed after its window closed falls behind the advancing `created_at.gte` and never appears in a later window. The other remedy is to widen each new window so that it overlaps the previous one by a few minutes. Either method can return activities you already hold, so deduplicate on the activity `id`.